**Q: Building an approval UI for Claude Managed Agents. Must I watch every subagent separately to notice when one asks for tool permission?**

No, the session-level event stream surfaces those requests. In Claude Managed Agents (beta), the stream at `/v1/sessions/{session_id}/events/stream` is considered the primary thread, and it carries a condensed view of activity across all of the session's threads. For subagents, it shows when their work starts, when it ends, and blocking events, which include tool permission requests.

What the primary thread omits is the full activity of each subagent. If your UI should also display everything a subagent did before it asked for permission, examine that agent's own session thread, the per-agent thread in which it works.